**Starting up, then running on a second machine**

Luis runs infrastructure for a freight broker. The link between Claude and his internal shipment tools is provisioned and configured on one virtual machine. He wants to start it, add two more machines, and wonders whether each needs its own credentials.

With MCP Tunnels (private beta), which connects Claude to MCP servers in a private network, a Docker Compose deployment starts like this:

```shell
export TUNNEL_TOKEN=$(sudo cat tunnel-data/tunnel-token)
docker compose up -d
docker compose logs -f
```

For a multi-VM deployment, Luis copies the `mcp-gateway/` directory to each host. The same tunnel token and certificates work across all replicas, so the extra machines reuse what he already has.

That directory includes `tunnel-data/`, which holds the private key of the certificate authority (`ca.key`) and the tunnel token (`tunnel-token`). Luis should consider moving both to secure storage.